**My understanding is that the data skill in Cirra AI Salesforce Admin only runs read queries, and you have to write the SOQL yourself. Correct?**

Neither part is correct. The sf-data skill, listed in the Claude marketplace as a "Salesforce data and SOQL expert", executes SOQL queries given either in natural language or as raw SOQL, so hand-written queries are optional. It can also build optimized queries with selectivity analysis. On the write side, sf-data inserts, updates, upserts and deletes records, and it merges duplicate groups. The skill in Cirra AI Salesforce Admin therefore changes Salesforce data as well as reading it.